**`json_schema` with `strict: true`: the accepted `response_format`**

`json_schema` combined with `strict: true` is the only form of `response_format` that the Claude API's OpenAI SDK compatibility layer accepts. That layer is what allows an official OpenAI SDK to call Claude models. The values `json_object` and `text` are rejected, not silently dropped: a request that sets either one gets a 400 error.